`AwsBackend` is the Anthropic Java SDK backend for Claude Platform on AWS, and it is available in beta. The class comes from the `com.anthropic:anthropic-java-aws` dependency, installed together with `anthropic-java`. `AwsBackend.fromEnv()` reads `ANTHROPIC_AWS_WORKSPACE_ID` along with the AWS default region/credential chain, and `AwsBackend.builder()` offers a second way to create the backend.

```java
AnthropicClient client = AnthropicOkHttpClient.builder()
    .backend(AwsBackend.fromEnv())
    .build();
```